Mei-Lin, a QA analyst, has to write up last night's incident. She needs details on the failure, the comments that engineers left on it, the release that went out, and the record of an alarm. All of it lives in her company's Honeybadger account, and she would like her AI assistant to pull it.

The Honeybadger plugin in the Claude marketplace is Honeybadger's official MCP server, and its listed retrieval tools include these eight:

```
get_alarm
get_alarm_history
get_check_in
get_dashboard
get_deploy
get_fault
get_fault_comment
get_fault_counts
```

Each name indicates its object. For the failure itself there are three fault tools: `get_fault`, `get_fault_comment` and `get_fault_counts`. The release corresponds to `get_deploy`, while alarms have both `get_alarm` and `get_alarm_history`. The remaining two, `get_check_in` and `get_dashboard`, concern check-ins and dashboards, which the server also lets an assistant manage.